**Where does Claude start when it implements a skill, and will it need anything from me?**

Following the skill-creator skill in Anthropic's financial-services repository, implementation begins with the reusable resources identified during planning: the files in `scripts/`, `references/`, and `assets/`. That step may require input from you. Skill-creator's example is a `brand-guidelines` skill, where the user may need to provide brand assets or templates to store in `assets/`, or documentation to store in `references/`. The two folders serve different purposes: `assets/` holds files used in the output, while `references/` holds documentation that Claude loads into context as needed.